Marisol organizes a yearly weekend away for her book club, and she does most of her planning in conversation with Claude. This year she wonders whether there is a way to look up short-term rentals from there, instead of copying details back and forth from a browser tab.

The Claude plugin marketplace on claude.com lists an entry that fits: Airbnb Search & Listings. Its listing calls it a Desktop Extension and summarizes its purpose as "Search Airbnb listings with advanced filtering and get detailed property information." That covers both halves of her task, finding candidate places and then learning more about each one. To get it, she opens the Airbnb Search & Listings page in the marketplace and uses its "Add to Claude" button, which opens in a new tab.